Before a Monday planning meeting, an engineering manager wants to know which of his team's positions are still unfilled and who has applied for them. The company stores this in Ashby, its applicant tracking system (ATS), and he would like to ask Claude about it.

The Ashby plugin in the Claude marketplace covers that kind of information. According to its listing, connecting Ashby to Claude gives "instant access to your ATS data including pipeline, candidate profiles, open roles, and applications." His question about unfilled positions falls under open roles, and his question about who applied falls under applications and candidate profiles. The pipeline is the fourth kind of data that the listing names.

He adds the plugin with the "Add to Claude" link at claude.com/marketplace/plugins/ashby. What he can see follows his existing permissions, according to the listing.